At a podcast network, an admin setting picks the Claude model for every feature, from episode blurbs to the upcoming sponsor slide decks. The developer wonders whether the deck feature can simply accept whatever name the setting holds.

It needs a condition. The decks come from the PowerPoint Agent Skill (`pptx`), a pre-built Skill that creates and edits presentations. Skills require code execution, so the `model` in that Messages API request has to be one that supports the code execution tool. A working combination is `claude-opus-5-6` with `max_tokens=16000`, shown here in the Python SDK:

```python
response = client.messages.create(
    model="claude-opus-5-6",
    max_tokens=16000,
    container={
        "skills": [{"type": "anthropic", "skill_id": "pptx", "version": "latest"}]
    },
    messages=[{"role": "user", "content": "Create a 4-slide sponsor pitch for a history podcast"}],
    tools=[{"type": "code_execution_20260521", "name": "code_execution"}],
)
```

Before allowing another model for decks, confirm that it supports the code execution tool.